**Q: When I use Claude Code in VS Code on a Python project, do I have to activate my venv by hand so `pip` installs to the right place?**

A: Not since Claude Code 2.1.21, released on January 28, 2026. That version added automatic Python virtual environment activation in VS Code, ensuring that `python` and `pip` commands used the correct interpreter. The behavior was made configurable through a setting with this name:

```
claudeCode.usePythonEnvironment
```

The release listed the feature specifically for VS Code, so that is where the automatic activation and the setting apply.